**Q: Fable 5.2 is the priciest Claude model in my comparison, so it must have the freshest knowledge, right?**

Price doesn't track that. The figure to compare is the reliable knowledge cutoff, meaning the date through which a model's knowledge is most extensive and reliable. Claude Opus 5.6 and Claude Sonnet 5.6 have the latest, Oct 2026. Claude Fable 5.2 stands at Jun 2026, the same as Claude Haiku 5.5. The legacy Claude Haiku 4.5 is furthest back at Feb 2025. That model also lists a training data cutoff of Jul 2025, which is a separate and later date, so don't mix it into a comparison of reliable knowledge cutoffs.